**Shortest notice I could get before an MCP spec feature is pulled?**

Ninety days. The usual minimum deprecation window for a Model Context Protocol (MCP) specification feature is twelve months, but it may be shortened through expedited removal when the feature presents an active security risk. That means a vulnerability that has a published security advisory or documented exploitation in the wild, and that cannot be mitigated in place. Even then a floor holds: the shortened window has to leave at least ninety days between the feature becoming Deprecated and its earliest removal. Core Maintainers must approve the shortening, so without a qualifying security risk and that approval, the twelve-month minimum stands.